To attack one hard mathematics problem over several rounds, the math-proof plugin for Claude Code repeats a cycle: write queries, send each one independently to a deep reasoning engine with a very large thinking budget, read the returned result files, and absorb what they established into a running summary before writing more queries. The role that directs this cycle is the judge, and the text that assigns it that role is the plan brief of the siege skill, invoked as `/math-proof:siege`.